**Comparing on-demand and threshold compaction: what the summarizer reads**

Two compaction features on the Claude API treat earlier thinking differently once a custom summarization prompt is supplied. Earlier thinking means the `thinking` blocks that the model produced in previous assistant turns. Preserved thinking means that a replayed block is checked against the conversation before it, so an edit to that history invalidates the block.

| Situation | Does the summarizer see earlier thinking? |
|---|---|
| On-demand compaction, server's prompt | Yes, with the rest of the conversation |
| On-demand compaction, custom `instructions` | Yes, with the rest of the conversation |
| Threshold compaction, custom instructions, model with preserved thinking | No, it is left out |

On-demand compaction is a beta, `compact-2026-09-04`, requested by adding `"compaction": {"type": "summarize"}` to a request. It gives harnesses that summarize in the background, or that keep the recent tail of a conversation, an append-only form in which thinking in the kept turns stays valid. That form exists on the Claude API, Claude Platform on AWS, Google Cloud Vertex AI, Microsoft Foundry and Claude in Amazon Bedrock (`bedrock-mantle`). The supported models differ by platform.

Supplying `instructions` changes what the summarizer is told, not what it reads. The custom text takes the place of the server's summarization prompt in full, and nothing from the default is merged in. The author therefore has to state two requirements personally: answer in text only, and make no tool call. A blank value is handled as though `instructions` had never been sent.

A successful on-demand call ends with `stop_reason: "compaction"`. Its content is one signed `compaction` block, with no other block next to it.